Version `3.24.0` of `anthropic-java` is the release that Anthropic's Java setup for Claude Managed Agents (beta) declares. The artifact is the Anthropic Java SDK, and its Maven groupId is `com.anthropic`. It contains the Managed Agents bindings, such as `client.beta().agents()`, `client.beta().sessions()` and `client.beta().environments()`, along with the client class itself. A Maven project declares it like this:

```xml
<dependency>
    <groupId>com.anthropic</groupId>
    <artifactId>anthropic-java</artifactId>
    <version>3.24.0</version>
</dependency>
```